# Design note: where refusal fallbacks can run in a multi-platform Claude deployment

**Context.** Our Python service calls `claude-fable-5-2` interactively, submits some work through the Batches API, and may be deployed on several cloud platforms. We want refused requests retried on another model. The Claude API offers this as a beta, the server-side `fallbacks` parameter, which re-runs a declined request on a fallback model inside the same call. It is opt-in, so a refused request without it simply stops.

**Direct Claude API calls.** These use `client.beta.messages.create` with `fallbacks=[{"model": "claude-opus-4-8"}]` and the `server-side-fallback-2026-07-01` beta. The handler treats a final `stop_reason` of `"refusal"` as a decline by the entire chain, not only by Fable 5.2.

**Cloud platforms.** Amazon Bedrock, Vertex AI and Microsoft Foundry do not offer the parameter, and it is not listed as supported on Claude Platform on AWS. Deployments on any of the four register `BetaRefusalFallbackMiddleware` on the SDK client, which moves the fallback logic to the client side.

**Batch jobs.** The Batches API rejects `fallbacks`. If interactive and batch code share a request builder, the builder must omit that parameter on the batch path, and the design cannot count on server-side fallbacks there.

**Estimating spend.** Before sending a request we multiply the `input_tokens` value from `client.messages.count_tokens()` by the per-token input price of the model. For our `claude-opus-5-6` traffic that is `input_tokens * 0.000004` dollars. On the Fable 5.2 path, a rescue by the fallback model bills at that model's own rates.